NextAuth.js v4 leaves out the checks of Steps 2 and 4 of Sign in with Claude (beta) once you swap its token request for one that you wrote. Step 2 verifies the callback's `state` and `iss`. Step 4 validates the ID token, and its signature check is among those lost. The risk isn't limited to this library, because other authentication libraries might act the same way. Whenever your customization removes those checks, write them into your own code: verify `state` and `iss`, then validate the ID token, signature included.